Tomasz began his morning session in the company's billing repository. Over a few hours the work drifted into a neighboring folder that holds a shared library. When he asked for a review, it didn't start, and the message included the words `but its shell has moved to`.

That wording comes from Claude Code's ultrareview, a code review started with either of these slash commands:

```
/code-review ultra
/ultrareview
```

The phrase says that the session's shell has moved to another location. The fix is to start a new session in the repository you want reviewed. Tomasz wants the shared library reviewed, so he opens a fresh Claude Code session in that repository and types `/ultrareview` there. If he had meant the billing code, he would have started the new session in the billing repository.